A chief technology officer has seen an AI agent sort alerts well and asks her staff what companies do with one after that.

Carvana, the online car retailer, offers an example. At the time of Anthropic's case study, half a dozen teams inside Carvana were building multiplayer flows on top of Claude Tag, Anthropic's AI agent for Slack. Multiplayer here means AI inside Slack, where entire teams can watch it work and jump in. The case study frames this work as bigger than triage, the investigation of alerts and incoming issues. Alex Devkar, Carvana's SVP of Engineering and Analytics, described the aim as product managers and engineers moving together from a bug or an idea to a shipped solution.